An auction house's lot-cataloguing assistant needs its effort level tuned. The developer looks through the request that defines the assistant, finds no effort setting next to the name and instructions, and wonders where it goes.

On a Claude Managed Agents (beta) agent, the setting belongs inside `model`. That required CreateAgent field has two forms. The short one is a bare string:

```json
"model": "claude-opus-5-6"
```

The long one is an object shaped `{id, speed?, effort?, inference_geo?}`. The model name moves into `id`, and the three optional keys set speed, effort and inference geography:

```json
"model": { "id": "claude-opus-5-6" }
```

For the cataloguing assistant, the developer switches to the object and adds an `effort` key beside `id`. `speed` and `inference_geo` can stay out until needed. Agents that set none of the three can keep the string.